**Claude won't ask for any program at all**

At a school district office, staff let Claude drive a short set of approved desktop programs. Today it asks for none of them. Rosa, the district's technician, wonders whether an empty list means "everything" or "nothing".

For the allowed apps list for computer use (Claude seeing the screen and using the mouse and keyboard), empty means nothing. While in use, this list names the only apps on members' computers that Claude can ask to use. Edits appear in the Compliance API activity feed, `GET /v1/compliance/activities`, as `claude_computer_use_allowed_apps_changed` (`ClaudeComputerUseAllowedAppsChanged`), among the `updates` of a `ClaudeOrganizationSettingsUpdated` activity.

`current_value` is the number of app IDs after the change and is always set; 0 means the list allows no app. A null `previous_value` has two possible meanings: no list had been saved, or the stored list could not be read.